Airbnb Search & Listings, a Desktop Extension for Claude, goes beyond searching and can return detailed information about a specific Airbnb property. Its page in the claude.com plugin marketplace gives four kinds of detail: the amenities, the policies, the location details and the highlights of the property. The page introduces these with the word "including", so they are not presented as a complete list.